**Q: Claude has two ways to use the web now. When do I pick Cowork's own browser and when the Chrome extension?**

Anthropic divides them by the kind of work. Claude Cowork's built-in browser, which is separate from your own and runs in the Claude desktop app, is for handing web tasks to Claude while you keep working. Its examples are gathering research for a report and collecting the month's invoices from a vendor portal. Claude in Chrome, the extension that gives Claude access to your own browser, is for the page you already have open, with the accounts you are already signed in to. Examples there are updating your CRM, working through your inbox, or editing the document in front of you.